**Timeline of a planning conversation that starts with an outline**

The `planning-goals` skill belongs to the shopping agent in Anthropic's commerce-agents repository on GitHub. It handles events, trips, projects and similar goals that need several purchases with a structure between them, along with later edits to the plan; it is not needed for one item. Its four parts are Frame it, Fill it, Show it and Change it, and it puts steps before items. The sequence below traces the case where the steps are uncertain.

**Turn 1: the outline.** The customer asks where to start, or names a goal that cuts along more than one line. Only in these circumstances does the skill have Claude send steps ahead of products. The plan-display tool, `present_plan`, shows step labels and the budget split with no items. Alongside it, the text asks the one question that would most change the outline. The question and the plan travel together.

**Turn 2: the items.** Products arrive on the next turn, attached to the steps. The aim is a plan that can be taken in at a glance, altered one piece at a time, and acted on when the customer chooses.

**Later turns: edits.** A request to change one step affects that step alone. Everything else stays as it was, including edits the customer made earlier, and Claude is told to re-present the plan after each change.

**Final turn: the purchase request.** When the customer says add, buy or check out, Claude is to put in the set they named, whether a step, a single item or the whole plan, and report in one line what went in.